Someone with a small business idea who wants an ecommerce website can describe what they sell, create a store, add products and then sell online. That sequence is what the Claude marketplace listing for the Shopify plugin offers, and the listing attributes the store creation to Shopify's AI store builder, used through Shopify for Claude.